After a bug report is forwarded without errors, the email-agent demo (anthropics/claude-agent-sdk-demos) hands back a sentence such as "Bug report forwarded to engineering team with P2 - Medium priority" along with `success: true`. Structured values travel beside it in `data`: the priority, the affected feature, and the address of the person who reported the bug, stored as `originalSender`. This object is the `ActionResult` returned by the TypeScript handler of the one-click action `forward_bugs_to_engineering`.

```typescript
data: {
  priority,
  affectedFeature,
  originalSender: email.from_address
}
```